The `--json` flag on `claude plugin install`, the Claude Code shell command that installs a plugin from a marketplace, prints the result as one JSON object on the last line of stdout. Parse that line alone, since any command the marketplace declares is printed ahead of it. Every result includes three fields: `command` names the subcommand that ran, such as `install`; `outcome` is `ok` or `failed`; and `message` describes the result in human-readable text. Fields such as `pluginId`, `scope` and `failureCode` show up only when they apply.

```bash
claude plugin install formatter@my-marketplace --json
```